Two consumers wait for each Claude reply in a movie-recommendation backend: a cache that stores strings and a template engine that expects dictionaries. The developer wonders what kind of object the reply is and how to convert it.

In the Anthropic Python SDK, the two directions use different types. Nested request parameters are `TypedDict`s, so a message is written as a dictionary with keys like `role` and `content`. Responses are Pydantic models, which come with helper methods for conversion:

```python
from anthropic import Anthropic

client = Anthropic()

message = client.messages.create(
    max_tokens=1024,
    messages=[{"role": "user", "content": "Recommend a heist film."}],
    model="claude-opus-5-6",
)

for_cache = message.to_json()
for_template = message.to_dict()
```

`message.to_json()` returns a JSON string, which suits the cache. `message.to_dict()` returns a dictionary, which suits the template engine. No hand-written conversion code is needed for either one.